**Questions about what a listed domain covers in Claude Managed Agents**

In Claude Managed Agents (beta header `managed-agents-2026-04-01`), the `web_search` and `web_fetch` tools can each carry a domain list: `allowed_domains` names the only hosts the tool can reach, and `blocked_domains` names hosts it cannot reach. The answers below apply to both kinds of list.

*If I list `example.com`, do I also need `docs.example.com`?*
No. A listed domain matches the host itself and every subdomain beneath it.

*Does it work upward or sideways?*
It does not. An entry of `docs.example.com` leaves out its parent `example.com` and its sibling `api.example.com`.

*Does capitalization matter?*
Hostnames are compared without regard to case, so `Docs.Example.com` and `docs.example.com` refer to the same host.

*Is `www.` special?*
It is an ordinary subdomain. Listing `www.example.com` does not cover `example.com`. The bare domain `example.com` covers both forms.

*Can I list both the `www.` form and the bare form?*
Yes. A domain may appear only once in a list, but `www.example.com` and `example.com` count as different domains, so the pair is not a duplicate. The `www.` entry adds no coverage, though, and it uses up a slot.

*How many slots are there?*
A list holds 1 to 64 domains, and each domain is 1 to 255 characters long.

*Can I narrow an entry to one part of a site?*
Only on `web_search`, where an entry such as `example.com/blog` carries a path suffix. The path cannot include spaces, `?`, `#`, or any of `$ , | ^ !`. A `web_fetch` domain cannot have a path. Plain hostnames remain the better choice even for `web_search`, since the search provider treats path suffixes as URL patterns and not as strict host rules.